Every night, a product-catalog service tags thousands of items for furniture sellers by submitting them to Claude together through Message Batches. The developer marks each request so that the matching seller pays. In the morning, those results are `errored`, each with `invalid_request_error`.

The sellers are connected through linked billing, the beta Claude Platform OAuth feature that charges a customer's Claude organization for an app's requests. A request inside a batch can't bill a customer. The refusal shows up in that request's batch result, with no error code.

The fix is to send those batch requests billed to the developer's own organization. This works only for an organization that is able to pay for its own requests. One that Anthropic has limited to billing customers can't use Message Batches at all.